**I want to hand off a side job to something that already knows everything we've discussed, while I keep going. Is that `/fork`?**

In Claude Code that is normally `/subtask <task>`. It spawns a forked subagent, meaning a background subagent that inherits the full conversation. The subagent works on the task while you continue, and its result comes back to the same conversation once it finishes.

`/fork` does something different: it copies the conversation into a separate background session.

One exception changes that split. When agent view is turned off, `/subtask` isn't available, and `/fork` is the command that spawns the forked subagent.